# Troubleshooting the US-Only Inference Setting in Claude Enterprise

US-only inference is the Claude Enterprise setting that keeps inference (the processing a model does to generate a response) within the United States. The entries below cover common problems with finding and changing it.

**The setting does not appear at all.**
Check the organization's plan. US-only inference exists only on usage-based Enterprise plans, so it is absent on Team plans and on legacy seat-based Enterprise plans.

**The setting is visible, but you cannot change it.**
There are two possible causes. The first is your role: a member whose Privacy permission is "Can view" gets read access only. Changing the setting takes a Primary Owner, an Owner, or a custom role with Privacy set to "Can manage". The second cause affects everyone in the organization. When an organization has previously opted out of global routing or has US-only inference requirements in its contract, the setting is already on and cannot be changed; existing pricing terms still hold, and the account team handles questions.

**The toggle was just turned on, and you want to know when it applies.**
The change should be instant, but some delay is possible depending on which Claude app is in use. The toggle applies to the whole organization.

**You are looking for the same control for the Claude API.**
This toggle belongs to the Claude Enterprise organization. Inference location options for the Claude API are a separate topic, described under data residency in the Claude API Docs.